The Fast Decision Tree of the Video SDK macOS runbook, in the partner-built Zoom plugin for Claude, has branches for stuck media and for trouble after an update. If media state is stuck in a Zoom Video SDK app, the tree points to a listener binding or order issue, or to a permission or device problem. If behavior becomes inconsistent after an update, it points to a version mismatch between the wrapper and the native SDK.